A summary, brief or report grounded in what research participants actually said can be assembled from verbatim responses and findings, drawn from a single study or from many. Users of the research platform Remesh can do this in Claude with the Remesh connector. That same connector supports exploring results by topic, by sentiment, by poll statistics and by audience segment, under what its listing calls "Analyze and synthesize."